A music teacher's lesson-booking agent behaves differently on two machines. On her MacBook, each click is displaced the same way. On a small virtual desktop, accuracy is just poor everywhere. Both run Claude's computer use tool, where the application sends screenshots and performs the clicks.

A constant shift in one direction usually means missing scaling. Claude's coordinates refer to pixels in the screenshot it received, and they are being applied to a display of another size. The fix is to multiply each coordinate by screen size divided by screenshot size before clicking. macOS Retina displays add a device pixel ratio of 2, so she either downscales the capture by 2x before sending it or halves the coordinates Claude returns.

Steadily poor accuracy points to a different cause, a resolution that is too low. For that machine, 1280x720 is the baseline to try.